**What do I log so that an on-call engineer can click through to the trace of a Claude Managed Agents session?**

Log a URL built from the session's ID. In the Anthropic Rust SDK, the beta call `client.beta().sessions().create(params)` returns a session whose `id` field fills the last segment of the trace link:

```rust
let session = client.beta().sessions().create(params).await?;
println!("Trace: https://platform.claude.com/workspaces/default/agents/sessions/{}", session.id);
```

In this code `params` is the `SessionCreateParams` value for the session. Check the `default` part of the path before you ship it. That segment is correct only when the API key belongs to the Default workspace. For a key in any other workspace, put that workspace's ID in place of `default`.